Legacy ZDR is short for legacy zero data retention. Under it, Claude Fable 5.2 (`claude-fable-5-2`) isn't available, with one exception: Anthropic can expressly authorize the use. The model requires 30-day data retention, which is a model-specific data retention requirement on Claude Platform. Without that express authorization from Anthropic, using Claude Fable 5.2 means accepting the 30-day period.